To find out whether a newly stored secret works, give it roughly a minute and then ask Claude to use the service from a Slack channel that has the Claude Tag Bundle attached. This check is needed because a successful create response doesn't show that the service accepts the secret. The beta Claude Tag API, which serves Claude Enterprise organizations only, adds Bundle credentials without trying them against the service.